A research-assistant product for investment firms has an internal Python admin tool. A client, Example Co, has sent an AWS account ID, a new bucket name and a region, and the developer wants the tool to register that bucket for the client alone.

This is a customer's Amazon S3 bucket under Enterprise Frontier Safeguards (EFS), in beta on Claude Platform. The Python SDK registers it through the Admin API:

```python
client = anthropic.Anthropic()

storage = client.beta.organization.external_storage.create(
    display_name="Example Co retention",
    user_profile_id="uprof_011CZkZCu8hGbp5mYRQgUmz9",
    provider_config={
        "type": "aws",
        "account_id": "444455556666",
        "bucket_name": "exampleco-claude-retention",
        "region": "us-east-1",
    },
)

print(f"id: {storage.id}")
print(f"status: {storage.status.type}")
```

The `user_profile_id` value ties the bucket to the client and must be in this call. The `provider_config` holds the details that the client sent. The returned object gives the registration's ID as `storage.id` and its status as `storage.status.type`.